**I run a team of twelve support agents, and leadership keeps asking whether the new Claude routing "made us faster." How do I put a number on that for the agents themselves?**

Use agent productivity, which looks at how many tickets agents can handle effectively after the routing solution is implemented. Track tickets resolved per agent, either per day or per hour, and compare against the figure from before the change. Improved routing should raise it, and the goal is a 10–20 percent improvement after the new system goes in. As an illustration, if each agent resolved 30 tickets a day beforehand, the target range would be 33 to 36 a day with the Claude router in place.